**Sponsoring an MCP proposal that has no single Working Group**

Some Model Context Protocol (MCP) proposals do not fit one Working Group: they change process, cut across several groups, or cover a topic for which no group is established. These have a direct route that still draws on consultation with relevant Working Groups. The route lowers no bar, since a proposal faces review and acceptance requirements identical to those for Working Group sponsorship. That route is sponsorship by the Core Maintainer group, as described in SEP-3398 (Release Cycle Updates), accepted 2026-10-14.